Weeks from launch, a release manager suggests that the developers try breaking their own product. It is a Constrained Offering at Red Team Access.

The Anthropic Cyber Defender Program Requirements (version 1.0, effective November 16, 2026) require independent penetration testing for Offensive Constrained Offerings (Red Team Access or Specialized Access) and for Defensive Constrained Offerings (Defense Access) operating under a data retention exemption. The tester must be a qualified independent third party, or an internal red team independent of the team that builds the offering. Anthropic provides the scope, which expressly includes attempts to obtain unconstrained model access.

All High and Critical vulnerabilities must be remediated before general availability of the offering or of any material change to it. Before general availability, Anthropic must receive the executive summary, all in-scope findings and evidence of remediation. The release manager schedules time for fixes as well as the test.